**When I prompt Claude I say what I want it to produce. A colleague told me I should also say what I'm trying to achieve myself. Does that really change anything?**

Your colleague has a point. The lesson "Set a clear goal for you and for the AI", in the Claude Academy course AI Fluency for Scientists (beta), treats these as two separate goals: your own goal, and your goal for the AI. Communicating both clearly helps ensure you get the kind of help you are looking for, because the way you frame your goal changes how the AI approaches the problem. For example, the AI's goal might be to write a step-by-step plan, while yours is either to accelerate your work or to improve its quality. Stating which one you mean steers the plan.